Amateur astronomers stack telescope frames with an assistant whose interim reports to Claude repeat all earlier output, and whose last report is followed by a result with nothing in it.

Both habits need changing for async tool calls on the Claude API. A progress update, a `running` result sent while the work continues, should state that the job is still going, carry the job ID, and otherwise hold only output that hasn't been sent:

```json
{
  "type": "tool_result",
  "tool_use_id": "toolu_01",
  "content": "Job 12: still running. Frames 201 to 260 aligned.",
  "status": "running"
}
```

When a running result has already delivered the last output, the call still gets a final result with brief `content`, such as `Job 12 has finished.` The API does accept a `completed` result without `content`, but Claude might then call the `wait` tool, expecting more output.